# Review comments on a Python `delete_project` helper for the Compliance API

```python
def delete_project(http, base, project_id):
    for attempt in range(5):
        r = http.delete(f"{base}/v1/compliance/apps/projects/{project_id}")
        if r.ok:
            return
        if r.json()["error"]["type"] == "invalid_request_error":
            time.sleep(10)   # assume a conflict, try again
    raise RuntimeError("gave up")
```

Here `http` is an already authenticated HTTP session and `base` is the API's base URL.

**Comment 1: the type check is ambiguous.** The Compliance API labels both 400 Bad Request and 409 Conflict as `invalid_request_error`. Test `r.status_code == 409`. That status means the request was well-formed and authorized but clashes with the project's current state.

**Comment 2: sleeping fixes neither conflict.** This endpoint has two 409 bodies. A classic project (`is_coordinated` is `false`) says it "cannot be deleted as it has chats attached to it". A project in the new projects experience says it "was not deleted as it has sessions attached to it that this API cannot delete".

**Comment 3: add a cleanup branch for classic projects.** Fetch user IDs through List organization users, then run these calls in order:

```text
GET    /v1/compliance/apps/chats?user_ids[]={user_id}&project_ids[]={project_id}
DELETE /v1/compliance/apps/chats/{claude_chat_id}
DELETE /v1/compliance/apps/projects/{project_id}
```

Repeat the middle call for each chat. Keep `user_ids[]` in the query, because `project_ids[]` needs at least one user ID beside it.

**Comment 4: stop the loop on the sessions conflict.** It arises when the project exceeds 5,000 sessions, when a chat is connected to the owner's computer, or when a session is beyond this endpoint's reach, for example a thread connected to the owner's computer or a thread session another user owns or started. All five attempts would get the same answer. Record that the refused call deleted nothing and that sessions removed by a previous request are still gone.